**`user_id`, `rbac_group_id` and `rbac_group_name` in Get Chat Project Usage**

`user_id` and `rbac_group_id` are conditional row fields in the Claude API's beta Get Chat Project Usage response (Claude Enterprise plan, `read:analytics` scope). `user_id` is present only when the request grouped by `user_id`, and `rbac_group_id` only when it grouped by `rbac_group_id`. `rbac_group_name` gives the group's display name alongside the id, but it is null if the group was deleted or its name could not be resolved. `rbac_group_id` remains the stable key.

```
GET /v1/organizations/analytics/apps/chat/projects?group_by[]=rbac_group_id
```